`ANTHROPIC_CONFIG_DIR` is the environment variable that the Claude SDK checks first when it locates its configuration directory, the folder that stores profiles (named configuration files shared with the `ant` CLI). The full lookup order is:

1. `$ANTHROPIC_CONFIG_DIR`
2. `~/.config/anthropic` on Linux and macOS
3. `%APPDATA%\Anthropic` on Windows

Because the variable ranks first, setting it takes priority over both operating-system locations.